**Q: `find-discussions` in the Slack plugin: search hits only, or whole threads?**

Whole threads, for the hits that matter most. After searching, the `find-discussions` command of the partner-built Slack plugin in Anthropic's knowledge-work-plugins repository directs Claude to call the `slack_read_thread` tool, which fetches a full thread conversation. Step 3 of the command reads: "For the most relevant results, use `slack_read_thread` to fetch full thread conversations so you capture the complete discussion context." Note the scope of that instruction. It covers the most relevant search results, and its stated purpose is to give Claude the complete context of each of those discussions.